Halfway through drafting a drug trial protocol, a medical writer reaches the heading on site oversight and is unsure how much to say there. Section 10.1.7, Clinical Monitoring, of the NIH/FDA clinical trial protocol template in Anthropic's clinical-trial-protocol skill asks for a general description of how the conduct and progress of the investigation will be monitored. The writer should cover who will conduct the monitoring, its type, frequency and extent, who will be given the monitoring reports, and whether independent audits of the monitoring will be conducted. The section does not have to carry every detail itself: the template allows it to refer to a separate, detailed clinical monitoring plan. If she goes that route, a short summary of those points plus a reference to the plan fits the template's example text.